**Listing the members of a Workspace in the Claude API**

Among the beta organization endpoints of the Claude API is List Workspace Members, which answers the question of who belongs to a given Workspace. It is an HTTP GET request:

```
GET /v1/organizations/workspaces/{workspace_id}/members
```

The endpoint lists the members of one Workspace at a time. Which Workspace is meant is decided by the single path parameter, `workspace_id`, a string that holds the ID of the Workspace. An application that wants the members of three Workspaces therefore makes requests against three different paths, each with its own `workspace_id`.

A request may also carry the `anthropic-version` header. This header is a string and is optional for the endpoint. The reference example sends it with the value `2026-10-21`.

Members come back as `BetaWorkspaceMember` objects in an array named `data`. The example 200 response shows one such member:

```json
{
  "type": "workspace_member",
  "user_id": "user_01WxYzAbCdEfGhJkMnPqRsTu",
  "workspace_id": "wrkspc_01AbCdEfGhJkLmNpQrStUvWx",
  "workspace_role": "workspace_admin"
}
```

Four fields appear on this example member. The `type` field reads `"workspace_member"`. The `user_id` field holds an ID that begins with `user_`, and the `workspace_id` field holds an ID that begins with `wrkspc_`. The `workspace_role` field is `"workspace_admin"` for this particular member. The name `workspace_id` thus turns up twice in one exchange: once in the path of the request, where it selects the Workspace, and once on the member object in the response.